When a tool on a Python MCP (Model Context Protocol) server needs checking, a developer wants to read its details and try it with chosen input values. The MCP Inspector, the browser-based debugger included in the Python MCP SDK, provides both as soon as a tool is picked from the list. This happens in the Inspector's Tools section, which accounts for most of the debugging work.